When a Windows user can't open an SSH remote session in Claude Desktop 4.4212.0 or later, and the device uses an OpenSSH client installed per user (an `sshClientPath` value that begins with `%LOCALAPPDATA%\`), two lines in the error details point toward the cause. They are checked in order: `Claude needs:` comes first, and `ssh:` is the fallback if the card lacks a `Claude needs:` line. To see them, select **View details** on the card titled "Ask your IT team to fix the configured SSH program".